Midnight UTC on May 9, 2026 is the scheduled time of a sample failed attempt in Claude Managed Agents (beta), stored as `"trigger_context": {"type": "schedule", "scheduled_at": "2026-05-09T00:00:00Z"}`. No session resulted, so the record shows `"session_id": null` and an `error` with type `environment_archived_error` plus a `message`. The scheduled deployment responsible appears as `"deployment_id": "depl_01xyz"`, and the record also holds `created_at` and an `agent` with `type`, `id` and `version`. The object carries `"id": "drun_01abc124"` and identifies itself as `"type": "deployment_run"`.